The `system` and `tools` fields of a Claude API request are what many input-reduction changes edit, such as moving a reference document behind a tool or deleting tool recaps from the system prompt. Where the harness allows it, apply these edits to new conversations only. A conversation already in flight pays for the change with a restarted prompt cache. On Claude models that run the preserved-thinking check, which compares the conversation as sent to detect edits, that conversation also ends up with invalid thinking blocks in its history.